Claude Fable 5.2 and Claude Fable 5.1 each ran alone on Anthropic's internal defect-search benchmark, and the newer model scored higher for less money at each effort level compared:

| Effort | Fable 5.2 score lead | Fable 5.2 cost |
| --- | --- | --- |
| `low` | 3.6 points | 32% less |
| `medium` | 3.8 points | 37% less |
| `high` | 6.1 points | 21% less |